The Zoom Tasks API inventory in the partner-built Zoom plugin, part of Anthropic's knowledge-work-plugins repository, nests assignees, collaborators and comments under `/tasks/items/{taskId}`. For each of these three resources it lists only GET, POST and DELETE operations. Updating appears once in the whole inventory, as `PATCH /tasks/items/{taskId}` (operation ID `updateTask`), which acts on the task itself.